**Q: Full list of the consumer apps Claude got in April 2026?**

Fifteen connectors for everyday life became available in Claude on April 23, 2026. Connectors are links that give Claude access to an outside app on the user's behalf. Anthropic listed these:

- AllTrails
- Audible
- Booking.com
- Instacart
- Intuit Credit Karma
- Intuit TurboTax
- Resy
- Spotify
- StubHub
- Taskrabbit
- Thumbtack
- Tripadvisor
- Uber
- Uber Eats
- Viator

Anthropic said at the time that more were on the way, so this list reflects the April 23, 2026 launch and not necessarily everything added afterward.